Redlining, extraction, comparison and drafting are the four tasks that Anthropic chose for a hands-on demonstration of Claude Cowork on legal material. The documents used are real legal documents, according to Anthropic's description of the session. This demonstration forms part of an on-demand webinar that Anthropic published under the name "Claude for Legal teams".